A ranked table of decision-makers with verified contact data is what a user receives after describing an ideal customer in plain English. The Claude marketplace listing for RocketReach, a plugin that integrates with Claude Code and Cowork, attributes this behavior to one of the plugin's five components, the one called prospect.